A freelance front-end contractor has added the Zoom Virtual Agent script to a client's furniture store site. Her question is about timing: at what moment should her code ask the chat to appear?

In the partner-built Zoom plugin from the anthropics/knowledge-work-plugins repository, the recommended Campaign-First Pattern ties that call to an event. The page registers a listener on `window` for `zoomCampaignSdk:ready`, and the call to `window.zoomCampaignSdk.show()` sits inside the handler, so it runs once the event has fired:

```html
<script data-apikey="YOUR_API_KEY" src="https://us01ccistatic.zoom.us/us01cci/web-sdk/zcc-sdk.js"></script>
<script>
window.addEventListener('zoomCampaignSdk:ready', () => {
  window.zoomCampaignSdk.show();
});
</script>
```

The first tag loads the SDK, with `YOUR_API_KEY` standing in for her client's key. The second block does not call `show()` at the top level of the script. It waits for the ready event and makes the call from there.